# The Tres Finance Onboarding Sequence, Stage by Stage

Customer onboarding in Tres Finance runs through three skills of the TRES Finance plugin for Claude Code, in a fixed order.

**Stage 1: upload wallets.** The `tres-wallets-upload` skill registers the wallets in Tres. The next stage depends on it: with no wallet onboarded there is nothing to collect, and the data-collection skill directs the user back to `tres-wallets-upload`.

**Handover.** A user who has just finished uploading wallets and is ready to bring in on-chain data is one of the cases meant to trigger `tres-data-collection-commit`. So is any request that mentions "commit", "collect", "data collection", "pull data", "fetch on-chain data", "sync wallets" or "refresh balances", such as "Sync my wallets", "Run the commit" or "Pull balances for everything".

**Stage 2: collect data.** The `tres-data-collection-commit` skill runs a Commit, which executes the platform's data-collection pipeline for each onboarded wallet and so pulls on-chain data into Tres Finance. Besides an onboarded wallet, it needs the TRES MCP tools `get_viewer`, `execute`, `build_query` and `introspect` to be available, and it needs `get_viewer` to succeed and return an `orgName`. The user chooses between full data collection (transactions and balances) and balances only. For someone onboarding for the first time who cannot decide, the skill recommends full data collection, because a Commit without transactions can succeed and still leave the ledger empty.

**Stage 3: validate balances.** The `tres-asset-balance-validation` skill cross-checks the balances collected in Stage 2 against DeBank.